On four platforms, a request can satisfy fallback credit's beta requirement with a header whose name doesn't mention the credit. Those platforms are Microsoft Foundry, Claude Models on Google Cloud (Anthropic managed), Claude Platform on AWS and the Claude API. Fallback credit, a Messages API beta, bills a post-refusal retry as though the conversation had begun on the second model. The headers in question are `server-side-fallback-2026-07-01` and `server-side-fallback-2026-06-01`, and no other platform lists them for this feature.